At a market-research firm on Claude Enterprise, analysts' claude.ai chats often continue as longer work in the cloud. A developer writing a cleanup script wants to know whether removing a chat also removes the cloud work behind it.

For a chat in the unified Claude experience, where a chat can continue in a session in the cloud, the Compliance API's Delete chat endpoint reaches one level deep. It deletes the sessions in the cloud that were started for the chat. It does not delete sessions that those sessions started.

Suppose a chat started session A, and A started session B. Delete chat removes the chat and A, while B remains. The script's report should reflect that boundary. The call needs a Compliance Access Key with the `delete:compliance_user_data` scope and cannot be undone.